A Claude for Education account, sponsored by a university, brings three access benefits. It opens up the newest and most advanced Claude models. It raises usage limits, so the account holder gets more messages per day than individual plans provide. It also grants priority access when traffic is high. Universities may customize features or add policies of their own, so students should confirm the details for their institution with its IT department.